`secret_store.region` and `secret_store.project` tell a self-hosted Claude Managed Agents server where its vault credentials go on AWS and on Google Cloud. The region setting names the AWS Region that holds the secrets. It applies only with `secret_store.type: aws_secrets_manager` and is required there, together with a `secret_store.prefix` that ends in `/`. The project setting takes the ID of the Google Cloud project that holds the secrets. It applies only with `secret_store.type: gcp_secret_manager` and is required there, and the prefix then ends in `-` or `_`. The prefix begins the name of every secret that the server creates.